Amazon Bedrock remains its own offering alongside Claude Platform on AWS; the two are separate and both exist at once. Bedrock, run by AWS as a partner, is the pick for a project that needs Bedrock's own ecosystem. Claude Platform on AWS, run by Anthropic, is the pick for a project that needs AWS-native IAM and billing while also having full parity with the Anthropic API, subject to some per-feature exceptions.